**All my stored OCSF events with `type_uid` `300403` look alike. How do I tell a renewed attestation from a changed one?**

Read `unmapped.action`, which your converter needs to populate. When the Claude Compliance API's Security posture activity `org_security_control_attestation_updated` is mapped to the Open Cybersecurity Schema Framework (OCSF) 1.6.0, the `action` values `changed` and `renewed` both become `activity_id` `3` (Update). The OCSF numbers alone cannot separate them. For that reason the mapping uses `action` twice: once to choose `activity_id`, and once copied unchanged to `unmapped.action`. A renewal then looks like this:

```json
{
  "activity_id": 3,
  "type_uid": 300403,
  "unmapped": { "action": "renewed" }
}
```